# QuickDesign's CLI path and MCP path compared

QuickDesign is a service for generating AI images and videos and for researching competitor ads. It can be reached in two ways, which the quickdesign skill in the anthropics/claude-plugins-community repository calls the CLI path and the MCP path. MCP is the Model Context Protocol, through which a client such as claude.ai calls an external server's tools.

| | CLI path | MCP path |
|---|---|---|
| What it is | The `quickdesign` binary | A Remote HTTP MCP server at `https://app.quickdesign.io/api/mcp` |
| Local install | Lives on the user's machine | No local binary required |
| Where it works | Claude Code, Claude Desktop, terminals, scripts | claude.ai (web), Claude Desktop's connector UI, any other MCP-aware client |
| Tool count | All 25 tools | 10 in Phase 1 |
| Paid generation | Available | Deferred to Phase 2 |

The two routes lead to one place. According to the skill's MCP reference, they surface mostly the same tools and hit the same BFF, its term for the backend service behind both. They share one identity and one credit pool, so a user need not choose and can connect both.

Coverage is where they part. The skill describes the CLI as faster and richer, and it tells Claude not to push MCP on someone who is clearly in Claude Code with the CLI installed.

Spending is the other dividing line. Anything that uses credits is currently CLI-only. The paid MCP tools, such as `quickdesign_image_generate`, `_video_generate` and `_ad_creator_generate`, are deferred until the OAuth path is stable, and the skill instructs Claude not to promise them yet to users on MCP through the web.